Whether it authenticates with an API key or with an Azure AD (Microsoft Entra) token provider, a TypeScript client for Claude on Microsoft Azure AI Foundry is given the name of the Foundry resource it should use. With the `AnthropicFoundry` class from `@anthropic-ai/foundry-sdk`, that name goes in the constructor option called `resource`.

```ts
// azureADTokenProvider comes from getBearerTokenProvider in @azure/identity
const client = new AnthropicFoundry({
  azureADTokenProvider,
  resource: 'example-resource',
});
```